A developer streams from the Claude API with `thinking={"type": "adaptive"}` in the Python SDK and finds no thinking text to print. On Opus 4.7+, Sonnet 5+, Fable 5/5.1/5.2 and Mythos 5/5.1/5.2 this is the default result, since thinking display is omitted unless the request opts in. The fix for seeing a summary of the thinking is the `display` field, set to `"summarized"`:

```python
thinking={"type": "adaptive", "display": "summarized"}
```